Coaches using a running-club app ask Claude to turn race results into a season summary file. Claude builds the file with the code execution tool, but the developer's workaround is to have Claude repeat the whole file in its reply and then to scrape it out of the text.

The Claude Files API removes that step, because it can download files created by skills or the code execution tool. The Messages response that created the file contains a `bash_code_execution_tool_result` content block, and the generated file's `file_id` appears there. With the Python SDK, the app passes that ID to the download call and writes the result to disk:

```python
file_content = client.files.download(file_id)

file_content.write_to_file("downloaded_file.txt")
```

Over HTTP, the matching request is `GET /v1/files/{file_id}/content`. This works for generated files only. Had a coach's results sheet been uploaded by the app, downloading it would return a 400 error.